**A reference folder the agent can search but not edit**

Say your self-hosted Claude Managed Agents worker (beta) keeps reference files outside the working directory, and the agent should `grep` them without changing them through `write` or `edit`. Two lists handle this. Putting the folder in `allowed_roots` (TypeScript: `allowedRoots`; Go: `AllowedRoots`) makes it reachable for the file tools. Adding it to `read_only_roots` (TypeScript: `readOnlyRoots`; Go: `ReadOnlyRoots`) makes `write` and `edit` refuse paths beneath it. Both are options of `AgentToolContext`. They govern file tools alone, so `bash` stays unconstrained.